**Q: I'm new to the Claude API and writing an onboarding script. How do I see who's in a group, put someone in, and take them out again later?**

The beta Organization endpoints handle membership of an RBAC (role-based access control) Group with three calls:

```
GET    /v1/organizations/rbac_groups/{rbac_group_id}/members
POST   /v1/organizations/rbac_groups/{rbac_group_id}/members
DELETE /v1/organizations/rbac_groups/{rbac_group_id}/members/{user_id}
```

`GET` lists the group's members, and `POST` on the same path adds a User. Removal uses `DELETE` with the User's ID appended as `{user_id}`. One limit affects your script: membership of groups provisioned by an identity provider, which have source type `"scim"`, cannot be modified via the API. That applies both to adding a User and to removing one.